**Is `repo:my-org/my-repo:*` fine for an admin federation rule?**

*It's our own repo, so a wildcard subject seems harmless. And `subject_prefix` is a prefix match anyway, isn't it?*

Both beliefs are mistaken. In a Claude Workload Identity Federation rule, `subject_prefix` is an exact match unless the value ends in `*`.

The trailing wildcard in `repo:my-org/my-repo:*` also matches GitHub Actions `pull_request` runs, including runs triggered from forks. On a rule with the `org:admin` scope, that means anyone who can open a pull request against the repository can mint a token with access to your whole organization.

Match the rule to one exact workload identity by pinning the subject to a protected branch:

```
repo:my-org/my-repo:ref:refs/heads/main
```